An application on the Claude API can summarize its older turns and resend recent ones verbatim if it uses `claude-haiku-5-5`; `claude-sonnet-4-6`, `claude-sonnet-5`, `claude-sonnet-5-5` or `claude-sonnet-5-6`; `claude-opus-4-6`, `claude-opus-4-7`, `claude-opus-4-8`, `claude-opus-5`, `claude-opus-5-5` or `claude-opus-5-6`; `claude-mythos-preview`, `claude-mythos-5`, `claude-mythos-5-1` or `claude-mythos-5-2`; or `claude-fable-5`, `claude-fable-5-1` or `claude-fable-5-2`. Those eighteen model IDs make up the supported list for keep-tail compaction, which is in beta under the header `compact-2026-09-04`.